**Q: If my Claude Code plugin removes a tool through a `tool.list` hook, does that cover agents too, or just the main conversation?**

It covers them all. Claude Code 2.1.323 (November 12, 2026) changed `tool.list` plugin hooks, the hooks a plugin uses to add tools or take them away, so that their additions and removals apply to the model and to every agent. A tool your hook removes is removed for each agent as well as the model, and a tool it adds is added for each of them. Keep that scope in mind when deciding what the hook adds or removes.